Meeting notes, search, and compliance are the use cases for live Zoom transcripts, and archiving and sentiment analysis are the use cases for live Zoom chat, as listed in the partner-built Zoom plugin's `zoom-rtms` skill. The format is JSON text in both cases. The Zoom service that supplies them to a backend is Realtime Media Streams, known as RTMS.